A publisher's manuscript-editing agent on a self-hosted Claude Managed Agents server shows two kinds of cutoff. Some requests to the model are dropped after five silent minutes, and others are canceled at twenty minutes in total. The developer expected a single timeout.

There are two. `limits.stream_idle_timeout` (`CMA_LIMITS__STREAM_IDLE_TIMEOUT`, default `5m`) is how long a model call's response can deliver nothing before the server gives up that attempt. It measures silence within one attempt.

`limits.model_call_timeout` (`CMA_LIMITS__MODEL_CALL_TIMEOUT`, default `20m`) is how long one model call can run before the server cancels it. Retries are included, so time spent on failed attempts comes out of the same twenty minutes.

If responses go quiet for long periods, the first setting is the one to change in the YAML settings file. If calls need more time overall, the developer should raise the second.